Working from a command line or inside a Microsoft 365 add-in doesn't rule out Claude's task-specific procedures. From the command line, the Claude Code CLI supports creating them, installing them, and invoking them. In the Microsoft 365 add-ins, the ones you have can be put to use as you work. These procedures are skills, the same feature that you find and turn on in claude.ai or the Claude desktop app.